**Authenticating a file download with the `api-key` header**

A Foundry key sent in a header called `api-key`, to a resource host under `services.ai.azure.com`, is what authorizes this request for a file's content:

```bash
curl https://$ANTHROPIC_FOUNDRY_RESOURCE.services.ai.azure.com/anthropic/v1/files/$FILE_ID/content \
    -H 'anthropic-version: 2026-10-21' \
    -H "api-key: $ANTHROPIC_FOUNDRY_API_KEY"
```

The command also sets `anthropic-version` to `2026-10-21`. It is the curl form of the Download File endpoint on Microsoft Foundry, and it succeeds only for tool-generated files such as those from the code execution tool.